**Our Claude Managed Agents bot has grown into one giant agent with every tool bolted on and a system prompt three pages long. Would splitting it up help, or is multiagent only for research?**

Splitting it is one of the main uses. In a multiagent session (Managed Agents beta), a coordinator agent delegates to other agents, each running in its own thread with its own prompt and tools. Specialists with narrow prompts and small tool sets fit well: picture a read-only reviewer limited to `read`, `glob` and `grep` next to a test writer that runs tests.

Two other shapes fit as well. One is research across several sources in parallel. The other is heavy reading, because each subagent gets a fresh context window and only its report returns, so the coordinator's context doesn't fill up.